**A file written with `bash` under `/mnt/memory/` never reached any store**

*My agent's `write` call to `/mnt/memory/todo.txt` was refused, so it used a shell redirect instead. Now the note isn't in the memory store. Surely everything under that folder gets synced?*

Only the store directories get synced. In a self-hosted Claude Managed Agents sandbox (beta), each attached memory store has its own directory, such as `/mnt/memory/user-preferences/`. Paths under `/mnt/memory/` that fall outside those directories are not scratch space.

Both things you saw follow from that rule. The worker's file tools refuse to write to such paths, which explains the refusal. Anything a shell command writes there is never synced to a store, which explains the missing note. A note meant to persist belongs inside the directory of a store attached with `access: "read_write"`.